The general counsel of a robotics company wonders why a screening tool would need to know anything about his business just to sort incoming invention ideas. The invention-intake skill in the ip-legal plugin of Anthropic's claude-for-legal repository answers by reading four things from the practice profile, the file that the plugin's cold-start interview writes. The first is the patent filing strategy, which determines the bar for strategic value. The second is the technology areas of interest, meaning where the company files and where it does not. The third is the filing budget posture, which shapes the recommendation in the output. The fourth is the approval chain: who signs off on a filing decision, and who receives the invention if it passes the screen. The skill has Claude load these before it reads the disclosure.